**Decision Guide: Where Work Goes After an AI Impact Assessment**

An AI impact assessment (AIA) drafted by the aia-generation skill, in the ai-governance-legal plugin of Anthropic's claude-for-legal repository, passes follow-up work to other teams and skills. These questions determine several of the routes.

**Are there conditions to meet before deployment?** Product and engineering get them as a list, with an owner and a deadline for each item. A phrase like "add oversight" is too loose for this handoff. The skill's sample condition adds a human review step before any automated email is sent, names the product lead as owner, and sets the deadline as before launch.

**Is personal data involved?** If so, Claude is to flag a parallel run of the privacy skill, provided that plugin is installed:

```
/privacy-legal:pia-generation [system name]
```

A PIA asks whether personal data is handled lawfully, while an AIA asks whether the system is designed and deployed responsibly. The AIA does not substitute for the PIA, so both should be run.

**Did new regulatory obligations emerge?** EU AI Act high-risk status and a new sector rule are the examples given. These go to the reg-gap-analysis skill, which tracks the gap.

**What happens next overall?** The skill closes with a next-steps decision tree, following the `## Outputs` section of the plugin's CLAUDE.md. Its five default branches are draft the X, escalate, get more facts, watch and wait, and something else. They are "a starting point, not a lock-in," and Claude customizes them to what the skill just produced. The lawyer picks the branch.